Leila has taken over marketing and support at a small cosmetics brand. The previous manager left partway through setup, so she does not know which messaging accounts already feed the team's Chatway inbox or what the missing ones need.

The `chatway-connect-channels` skill, part of the WooCommerce Customer Support by Chatway plugin in the Claude marketplace, is built for this setup work. It connects four channels to a Chatway inbox: WhatsApp Business, Facebook Messenger, Instagram and email. It also checks which channels are already connected and explains each channel's requirements.

Both of those functions fit Leila's problem. She can ask Claude which channels are connected to learn what her predecessor finished. If Instagram and email turn out to be missing, the skill can explain what each requires and then connect them.